Three of Aaliyah's coding sessions never reached her new Windows PC, and importing the file again changed nothing. One worked in a folder on the team's mapped network drive, and another she had started without picking any folder.

An import in Claude Desktop on third-party (3P) doesn't move a Code session in these cases:

* The last screen lists its folder under **Folders with Code sessions that can’t be imported**.
* On Windows, its folder is on a mapped network drive.
* It was started without choosing a folder, in which case the last screen lists no folder for it.

Aaliyah asks her administrator to copy her data, which puts her application-data directory and related folders at the same paths on the new device. A copy needs the same platform, OS user name, and home-directory path, and it replaces data already on the new device.